Evals grounded in real traffic need a record of the requests that an application actually sent to Claude. Attributing a request to a particular user or product feature needs that request to sit within the application's own traces, linked to whoever or whatever sent it. OpenTelemetry tracing from the Anthropic SDK and the Claude API supports both of these goals.